**Where to put the request in a band's tour-booking agent**

A booking tool for independent musicians uses Claude Sonnet 5.5 to check venue calendars city by city. Two developers agree that bands need more running commentary but disagree on where to ask for it.

The commentary is made of progress updates, short notes between tool calls, in beta on the Claude API. Claude Sonnet 5.5 writes fewer at higher effort and in long tool chains. Two documented approaches raise the count, and they differ in where the request goes:

- **System prompt:** the request for updates is written there.
- **Turn-scoped system message:** the application counts silent tool-calling steps, then sends a message asking for an update, as in the example "Reminding a quiet agent to send progress updates."

Either way the text must be returned. On Claude Sonnet 5.5, use `type: "between_tools"` with no beta, or `display: "updates"` with the `thinking-display-updates-2026-08-18` beta.